Rafael runs the platform team at a software consultancy and is building an inventory of its agents. He has noted the settings of individual tools such as web search and write, and now he wants the toolset's defaults in the same table.

The Anthropic Terraform provider, a public beta, reports them in its `anthropic_beta_agent` data source, which retrieves a Claude Managed Agents agent by `agent_id`. Next to the per-tool `configs`, the toolset has a block named `tools.agent_toolset_20260401.default_config`. It has two read-only attributes: `enabled`, a Boolean, and `permission_policy`, the permission policy for tool execution.

```text
tools.agent_toolset_20260401.default_config
  enabled            (Boolean)
  permission_policy  (Attributes)
```

These are the same two attributes that `configs.write` has, so Rafael can use one pair of columns for both rows. The defaults block has no domain lists or location; those belong to `configs.web_search`.